**Same interface, different place of execution**

Two sessions opened at claude.ai/code can use one interface while running in different places. In one, the code executes on the user's computer, which keeps locally configured MCP servers, tools, and project settings within Claude Code's reach. In the other, execution happens on cloud infrastructure that Anthropic manages unless something else is chosen. The kind that runs on the local machine is a Remote Control session, and the kind that runs on cloud infrastructure is a Claude Code cloud session.